**Previewing a plugin's components inside a Claude Code session**

You can see which skills, agents, commands, hooks, MCP servers and LSP (language) servers a Claude Code plugin adds before you install it. Type `/plugin` during a session, pick the plugin, and look in its details pane for the part titled **Will install**. Treat it as an overview only. A hook appears in the listing without the command it executes, so learning what the hook does takes reading the plugin's `hooks/hooks.json` file.